**I'm new to all this. How do I install the Rust Analyzer LSP plugin's tooling, and do I have to switch it on every time I open a project?**

The listing for Rust Analyzer LSP, the Claude Code plugin that integrates the official Rust language server, names three installation routes: rustup, Homebrew, or your package manager. You don't need to switch it on by hand each time. According to the listing, once installation is done the plugin activates automatically when you are working with Rust files. The trigger is the work on Rust files, so after installing you can start on your Rust code and ask Claude about it.